**Async tools: definition, status and beta header**

Async tools belong to Claude Managed Agents, are in beta, and fall under the beta header `managed-agents-2026-04-01`. With the feature on, the agent writes short scripts and makes its tool calls from them. While those calls run, it can carry on with other work and respond to incoming messages. The feature targets agents with slow tools, which otherwise go quiet for minutes at each call and leave users unable to ask anything until the tool returns.